**Q: I figured Claude Tag only sees the current snapshot of a GitHub repo. Can it tell me who changed something and when?**

It sees more than a snapshot. The clone that Claude Tag makes of a GitHub repository includes the full commit history, so history questions are answered from the same checkout as code questions. You can ask in Slack when a behavior last changed, in which commit, and who wrote it:

```text
@Claude in acme/data-pipeline, did the export retry behavior change recently? Find the commit that changed it, when it landed, and who wrote it.
```

For questions about who owns a path, Claude also reads the `CODEOWNERS` file if the repository keeps one.